A data analyst at a health system notices that a dashboard always reports ten matching patients, however common the name searched. The developer behind the FHIR search had been counting only the rows in the batch it returned.

The Python example in the pagination reference of the fhir-developer skill, part of Anthropic's Claude for Healthcare plugin, avoids this. It is an async handler, `search_patients`, registered with `@app.get("/Patient")`, and it takes `name`, `_count` (the page size, default 10) and `_offset` (the starting index, default 0):

```python
@app.get("/Patient")
async def search_patients(
    name: str = None,
    _count: int = 10,
    _offset: int = 0
):
```

In the Bundle it returns, the resource that wraps one page of results, `total` comes from a separate count query rather than from the page size:

```python
"total": db.count_patients(name=name),
```

That line is the pattern the developer can follow to report the full number of matches.